Plugin marketplaces hosted on claude.ai have a naming prefix set aside for them in Claude Code. A marketplace hosted anywhere else that borrows it, say one called `claudeai-tools`, is turned away by `claude plugin marketplace add` with `Cannot add marketplace "<name>": names starting with "claudeai-" are reserved for marketplaces hosted on claude.ai`. The reserved prefix is `claudeai-`.